Revenue Analysis is a one-page part of the earnings-analysis skill's report template in Anthropic's anthropics/financial-services repository. It explains the total revenue beat or miss, breaks revenue down by segment, geography or product, covers year-over-year (YoY) and sequential trends, and compares results with guidance if guidance was provided. Its table, Quarterly Revenue Progression, lists total and segment revenue for four quarters, `Q[X-3]` through `Q[X]`, with YoY and quarter-over-quarter (QoQ) change.